**Keep cookies: Per session and Until quit**

**Per session** and **Until quit** are the alternatives to **Shared** in the **Keep cookies** setting of the built-in browser in Claude Desktop on third-party (3P). With **Per session**, each Code session keeps its own sign-ins and cookies. With **Until quit**, the app clears the sign-ins and cookies of Code sessions when it quits. **Until quit** is the default in a HIPAA-ready organization on the Enterprise Admin Console, and it is the default for every user before Claude Desktop 20.10192.0.